A history teacher preparing lessons wants to turn a museum's public web articles into tidy text for a language model. His old laptop is nearly out of disk space, so before picking a tool he asks whether he must put a new program on it, and which machine actually retrieves the articles.

For Page2AI, a plugin in the Claude marketplace that converts a public web page URL to clean Markdown for LLM (large language model) context, the listing answers both questions. Pages are fetched by the hosted Page2AI server at page2ai.igorsaevets.com. Because that remote server does the fetching, nothing is installed on the user's computer. The teacher provides the URL of a museum article, the server at page2ai.igorsaevets.com retrieves the page, and he gets Markdown with the headings and tables kept and the navigation dropped.